A music-lesson marketplace has bucket-setup tools in both PHP and Rust. One engineer wants matching failure logs, so she copies the PHP approach of printing the error message into the Rust tool. The Rust log lacks the code that the PHP log shows.

Both tools call the Admin API for customer-owned storage, the Enterprise Frontier Safeguards (EFS) beta feature that keeps Sealed Safety Data in your own bucket. When the API refuses a request, the Anthropic PHP SDK call fails with an error whose text holds the whole response body, `error.details.error_code` included. The Python, TypeScript, C#, Go, Java, and Ruby SDKs do likewise.

Rust is the one that differs: the Anthropic Rust SDK does not put the body in the error's text. In the Rust tool she should call `error_code()` on the API error and log that.